**"Good test prompts" in the agent-sdk-workshop README template**

"Good test prompts" is the list in the agent README template of anthropics/agent-sdk-workshop where an author supplies inputs for trying out the agent. The template asks for four kinds, each shown as a quoted placeholder to replace with a real prompt:

```markdown
- "The default task"
- "A variation that tests a different path"
- "Something that should be easy"
- "Something that should be hard"
```